**Tracing a skill back to its plugin**

*I'm new to the admin side of Claude. Some of our skills arrive bundled in plugins, and I'd like to know which plugin a skill in the usage report belongs to. Is there a way to connect them?*

Look at `plugin_id` on each row returned by Get Skill Usage (`GET /v1/organizations/analytics/skills`). It holds the ID of the plugin that the skill came from, in the same form that the Plugins API returns, so the two sets of data can be matched on that value.

Expect null in two cases: when the originating plugin isn't known, and for Anthropic's plugins. A null therefore doesn't prove that a skill came from outside a plugin. The endpoint needs a Claude Enterprise plan and an API key with the `read:analytics` scope.